**claude-sonnet-5 in the Anthropic Java SDK**

claude-sonnet-5 became a supported model in the Anthropic Java SDK with version 2.46.0, released on 2026-06-30. Support for the model was the only feature of that release. An earlier Sonnet model, claude-sonnet-4-6, had been added to the SDK in version 2.15.0 on 2026-02-19.